An interior-design assistant's admin console is supposed to show "under review" once staff put a client firm forward for approval. The label never appears, because the code waits for a notification from Anthropic before showing it.

No notification is coming. On Claude Platform, the `user_profile.program_status_updated` webhook event covers many Enterprise Frontier Safeguards (EFS) status changes, but these three send nothing:

- The status becomes `pending` because the platform marked the customer for EFS.
- A user profile without EFS approval is declined.
- A user profile is deleted.

The second case matters just as much for this console: a firm that is declined without ever holding approval could stay "under review" on screen indefinitely. These changes need a scheduled check, a recurring job that retrieves each customer with `GET /v1/user_profiles/{id}` and reads the status from `programs.efs`. The webhook stays in place for the changes it does report.